Tagging an agent with your own labels, such as an owner or a project name, and equipping it with subagents are separate tasks in Claude Managed Agents. Free-form labels are key-value pairs, and they are stored in the agent's `metadata` object. Subagents, along with dynamic workflows and the advisor, are set up in the `multiagent` object. An agent, the versioned configuration that sessions reference by ID, may include one of these objects, both or neither.